**How can I tell whether my MCP servers actually connected?**

*New to the Claude Agent SDK. I get an answer back, but I have no idea if the server was ever reached.*

Read the system init message, which arrives among the messages you iterate over from `query()` and lists the MCP servers with their status. In TypeScript:

```typescript
if (message.type === "system" && message.subtype === "init") {
  console.log("MCP servers:", message.mcp_servers);
}
```

In Python, import `SystemMessage` from `claude_agent_sdk` and read the list from `message.data`:

```python
if isinstance(message, SystemMessage) and message.subtype == "init":
    print("MCP servers:", message.data.get("mcp_servers"))
```

A server that needs authorization may still appear as `pending` here. To confirm whether it needs credentials, poll `mcpServerStatus()` in TypeScript or `get_mcp_status()` in Python.